Defense Access, a tier of Anthropic's Cyber Verification Program (CVP), restricts API keys in the Claude Console workspaces it is assigned to. Until February 28, 2027, it allows only API keys that expire within seven days. After that date, it doesn't allow API keys. The other two tiers, Red Team Access and Specialized Access, need API keys turned off.